`credentials.json` and `token.pickle` are the two sensitive files used by the Accounting Email Listener, a Python Gmail script in the email-agent demo of anthropics/claude-agent-sdk-demos. The first holds the OAuth client credentials and the second the Gmail authentication token, and neither may ever be committed to version control. Both should be listed in `.gitignore`, along with `processed_emails.json`, the file of processed email IDs:

```bash
echo "credentials.json" >> .gitignore
echo "token.pickle" >> .gitignore
echo "processed_emails.json" >> .gitignore
```